**`curl` check for MCP Registry HTTP verification**

This `curl` command requests the HTTP authentication file in the same way as the official MCP Registry (in preview) does during `mcp-publisher login http`:

```bash
curl -sS -o - -w '\n%{http_code}\n' \
  -H 'Accept: text/plain' \
  -A 'mcp-registry/1.0' \
  https://example.com/.well-known/mcp-registry-auth
```

It sends the Registry's `Accept` header and user agent, then prints the response body followed by the status code. Replace `example.com` with the domain being verified. Ideally it is run from a network other than your own. A success is still not proof that the Registry can reach the endpoint.